After hiring two more writers, the founder of a small gardening-supplies company notices that he explains the house style afresh for every assignment. He has writing he is happy with and knows his customers well, but nothing is written down that a colleague or an AI assistant could follow.

In the Claude marketplace, the Brand Tone Skills - Automations.app plugin offers brand-voice-guide-builder. This skill creates a practical brand voice and tone style guide from four kinds of input: approved examples, audience needs, positioning and editorial rules. It is meant for cases where a team or an AI assistant needs a reusable on-brand writing standard, which describes his growing team. To use brand-voice-guide-builder, he collects the pieces he has approved, notes what his customers need, states how the company positions itself and lists the editorial rules he keeps repeating.